**A plugin the catalog doesn't seem to have**

A teammate messages Lucia, a backend developer, a one-line install command. She runs it and Claude Code replies `Plugin "<name>" not found in marketplace "<marketplace>"`.

This message can follow either `/plugin install <name>@<marketplace>` in a session or `claude plugin install <name>@<marketplace>` in the shell. A marketplace is a catalog Claude Code installs plugins from, and the error means the plugin name isn't in the copy of that catalog on her machine.

The same message can appear when she hasn't added the marketplace at all. If the message says so, she follows the step it gives. Otherwise she can test from her shell:

```shell
claude plugin marketplace update <marketplace>
```

If that prints `Marketplace '<marketplace>' not found`, Lucia needs to add the marketplace first and then retry the install.